A release engineer wants a web page that lists his team's open pull requests, fresh on every load. He wonders whether the page's code will end up holding his GitHub login.

It won't if he builds the page as a Claude Code artifact, a live page published from his session to claude.ai, backed by an MCP connector from his claude.ai account. A connector-backed artifact never sees anyone's credentials. claude.ai makes the connector calls on the page's behalf, by default through the viewing account's connected tools.

He names the connector and the data in his prompt:

```text
Build a dashboard artifact of our open pull requests that pulls the live list through my GitHub connector when the page loads.
```

This needs Claude Code v2.1.209 or later on a Pro, Max, Ultra, Team, or Enterprise plan.